**Say a conversation has thinking blocks A, B, C, D and E. Which subsets can I resend to Claude Sonnet 5.5?**

Any contiguous window of the originals. The Claude API's preserved-thinking check, which applies on Claude Sonnet 5.5, allows a run dropped from the front (oldest first, or after a compaction block the oldest following it), a run dropped from the back, or both. Adjacent thinking blocks within one turn count as a single block.

- C, D, E passes, because the front was dropped.
- A, B, C passes, because the back was dropped.
- B, C, D passes, because both ends were dropped.
- A, B, D, E fails at D and E, because C came out of the middle.

Reordering blocks fails the same way: the block after the gap and every later one.